`growthRates` is the month-over-month growth list in the year-to-date usage example (`getYTDUsage()`) of the partner-built Zoom plugin's minutes-calculation guide, in anthropics/knowledge-work-plugins. For each month after the first, it compares participant-minutes (summed participant session durations) as `(curr - prev) / prev * 100`, formatted to one decimal with a percent sign. When the previous month's usage is zero, the entry reads `'N/A'`.

```javascript
const growthRates = [];
for (let i = 1; i < monthlyBreakdown.length; i++) {
  const prev = monthlyBreakdown[i - 1].participantMinutes;
  const curr = monthlyBreakdown[i].participantMinutes;
  growthRates.push({
    period: monthlyBreakdown[i].period,
    growthRate: prev > 0 ? ((curr - prev) / prev * 100).toFixed(1) + '%' : 'N/A'
  });
}
```